The Conductor MCP server distinguishes between two types of search output, according to its listing in the Claude marketplace. One type is traditional SEO (search engine optimization) results, and the other is AI-generated responses. The listing adds that Conductor allows comparison across locations and languages. Conductor is a plugin that can be added to Claude and that reports on a brand's visibility, sentiment and rankings.